**I'm tired of clicking through the Claude Console whenever a team needs a cap on its workspace. Is there a programmatic route?**

Yes, the Rate Limits API. It lets you do two things in code: read your Claude API limits and set workspace limits. The Claude API enforces service-configured limits at the organization level, and workspace limits are the user-configurable ones that you can add for your organization's workspaces. With the Rate Limits API, you can set those from a script. For a quick manual look at your current limits, the Rate limits page in the Claude Console at `platform.claude.com/spending/rate-limits` is still available.